**A short glossary of Claude prompting terms**

Each entry describes a technique for current Claude models, including Claude 4.6 and later models and Claude Haiku 4.5.

**Few-shot prompting (also multishot prompting).** This is the practice of placing a few well-crafted examples in the prompt. Examples rank among the most reliable ways to steer the format, tone and structure of Claude's output, and they improve both accuracy and consistency. The count that gives the best results is 3–5.

**Relevant example.** An example is relevant when it closely mirrors the actual use case. A prompt that drafts release announcements needs sample announcements of the kind that the team really publishes.

**Diverse examples.** A set is diverse when its members vary and cover edge cases.

**Structured examples.** A structured example sits in an `<example>` tag, and several of them sit together in `<examples>`, so that Claude can tell samples from instructions:

```xml
<examples>
  <example>{{FIRST_SAMPLE}}</example>
  <example>{{SECOND_SAMPLE}}</example>
  <example>{{THIRD_SAMPLE}}</example>
</examples>
```

**XML structuring.** The term refers to wrapping each type of prompt content in a tag of its own, such as `<instructions>`, `<context>` or `<input>`. It is especially useful when one prompt mixes instructions, context, examples and variable inputs, because the tags remove ambiguity about which text is which and make a misreading less likely.

**Long context prompting.** This name covers prompts that carry large documents or data-rich inputs of 20k+ tokens. It consists of three habits. The long-form data is placed at the top, each document is tagged together with its metadata, and Claude is asked for the relevant quotes before it starts on the task itself.